**Claude Desktop restarted after I entered our Claude for Government bootstrap address. What does sign-in look like now, and should I just click through whatever prompts show up?**

Read two of the prompts before you accept them. Start by choosing Sign in with your organization. The app displays a pairing code, and you complete sign-in in your browser.

Return to Claude Desktop afterward. If it asks you to confirm the account, check the email address and select Continue. A small window then asks to apply settings and lists an address. Confirm that this address is on your agency's Claude for Government host, and only then select Allow.